Ines, a researcher, found Notion and Slack already connected when she first logged in to her employer's Claude workspace. She also uses another service that IT never set up, and she assumes the company's list is all she can have.

The ready-made connections come from Enterprise-managed auth, the feature on Claude's Team and Enterprise plans through which admins authorize a connector once and members get access automatically. It handles the connectors an admin enables for the organization. Individual members can still add personal connectors on top of those, so Ines can connect additional services for her own use.

There is a limit on using a personal account with a work tool. An admin can require that a given connector only ever connects through managed authorization, which keeps personal accounts out of that tool.